**`integrate_datasets`**

`integrate_datasets` is the complete-pipeline function in the scRNA-seq integration reference of the scvi-tools skill, part of Anthropic's bio-research plugin. Its first argument, `adatas`, is a dictionary of `{batch_name: AnnData}`. The other parameters default to `batch_key="batch"`, `labels_key=None`, `n_top_genes=2000` (the number of highly variable genes) and `n_latent=30` (latent dimensions). It returns two things: the integrated AnnData and the trained model.

```python
def integrate_datasets(
    adatas,
    batch_key="batch",
    labels_key=None,
    n_top_genes=2000,
    n_latent=30
):
```